**Returning one document by ID from an MCP server**

When a user mentions a specific file, the client has to retrieve that file's contents from its Model Context Protocol (MCP) server. The URI must carry the document's ID, and the server should report an error if no such document exists. The MCP Python SDK code below does both, raising `ValueError` for an ID missing from the `docs` mapping:

```python
@mcp.resource(
    "docs://documents/{doc_id}",
    mime_type="text/plain"
)
def fetch_doc(doc_id: str) -> str:
    if doc_id not in docs:
        raise ValueError(f"Doc with id {doc_id} not found")
    return docs[doc_id]
```

The `{doc_id}` parameter makes `fetch_doc` a templated resource.